**Where audience, claims, condition and subject prefix live on a federation rule**

If you are looking for a federation rule's `audience`, `claims`, `condition` or `subject_prefix` in Claude API output, you won't find them at the top level of the rule in the example response. All four are grouped one level down, with `claims` holding string values such as `{"foo": "string"}`. The object that holds them is named `match`, and it appears on the rule returned by the beta List Federation Rules endpoint (`GET /v1/organizations/federation_rules`).